Once a quarter, someone at a bike-rental company swaps the long-lived secret that its Go support bot uses to reach Claude, and twice the swap has been forgotten. The bot's hosts already run SPIRE, which issues workload identities on demand.

Workload Identity Federation (WIF) fits. With WIF, the credential a workload presents to the Claude API is a short-lived identity token from the company's own identity provider. Here that token is a JWT-SVID, the signed JSON Web Token that SPIRE issues. After the company registers a federation issuer and a federation rule, the Anthropic Go SDK takes a function that fetches the token (`source` comes from `workloadapi.NewJWTSource(ctx)` in go-spiffe):

```go
fetchJWTSVID := func(ctx context.Context) (string, error) {
	svid, err := source.FetchJWTSVID(ctx, jwtsvid.Params{Audience: "https://api.anthropic.com"})
	if err != nil {
		return "", err
	}
	return svid.Marshal(), nil
}

client := anthropic.NewClient(
	option.WithFederationTokenProvider(fetchJWTSVID, option.FederationOptions{
		FederationRuleID: os.Getenv("ANTHROPIC_FEDERATION_RULE_ID"),
		OrganizationID:   os.Getenv("ANTHROPIC_ORGANIZATION_ID"),
		ServiceAccountID: os.Getenv("ANTHROPIC_SERVICE_ACCOUNT_ID"),
		WorkspaceID:      os.Getenv("ANTHROPIC_WORKSPACE_ID"),
	}),
)
```

The token must carry `iss` and `iat`. SPIRE sets `iat` automatically, and `iss` comes from its `jwt_issuer` server setting.